Download Transcript is a command in the Claude pane of Claude for M365, found under More options. It produces a file containing the user's chat, and that transcript shows what Claude was doing when a problem started. An IT admin investigating an Office crash or hang asks the user to run the command: open More options in the Claude pane first, and then select Download Transcript.